A nonprofit's treasurer asks Claude for the organization's daily spend and gets a chart that starts only about a month ago, although her board report covers the whole year so far. Nothing is broken. Analytics chat, the Enterprise plan feature for plain-language usage questions, covers the last 30 days by default. To change the window, she states the range in the question itself, for example "show me daily spend since January 1." Phrases such as "for March" or "year to date" work too. Being specific about dates is the way to get the period she needs, and she can supply the range as a follow-up in the same conversation. Access requires the same permissions as the rest of the analytics dashboard.